`configs`, an optional field of an `mcp_toolset` entry, holds per-tool overrides keyed by tool name. Its companion `default_config`, also optional, sets defaults for all tools on the server. The entry itself is the item in `tools` that references a remote MCP server in the Claude Messages API's MCP connector (beta). With `default_config` set as below, the toolset is in allowlist mode:

```json
{"type": "mcp_toolset", "mcp_server_name": "example-mcp", "default_config": {"enabled": false}}
```